Before a project's risks are assessed, three inputs are collected from the scientist: a summary of the project, expectations about its timeline, and the scientist's biggest concerns about it. The summary comes from Skill 1, the preceding step of the scientific-problem-selection skill. Asking for these items is how Claude is instructed to start Phase 1 of Risk Assessment and Assumption Analysis, which is Skill 2 in Anthropic's bio-research plugin.